**`stop_details` and refusals on an `end_turn` idle event**

`stop_details` (`stopDetails` in Java and PHP, `StopDetails` in C# and Go) on an idle event can report a refusal in Claude Managed Agents (beta) with async tools. With no script open, the idle event can have `end_turn`, and the field then reports the refusal only if it gave a category or an explanation. Only an idle event reports a refusal, so nothing reports it while a script works. If the agent reads a message first, no event reports it.